For finding an attorney, solicitor or barrister, a lawyer referral service is called the fastest starting point in the setup of the commercial-legal plugin (anthropics/claude-for-legal). Most professional regulators are said to offer one, and free or low-cost first consultations are described as common. Those named are US state bars, the SRA/Bar Standards Board for England & Wales, and the Law Society in Scotland, Northern Ireland, Ireland, Canada and Australia, or a jurisdiction's equivalent. Legal aid organizations are suggested for individuals, and local law school clinics or US SCORE mentors for small businesses. The cold-start-interview skill gives this advice to non-lawyers lacking regular attorney access.